**Connectors in Claude Cowork**

Connectors link Claude Cowork to the tools a person already uses, such as HubSpot, BigQuery or Google Drive, so that Cowork works directly with those systems. They are set up by navigating to Customize → Connectors in Cowork. Direct access makes Cowork more powerful, and the user remains in control of permissions and access for the tools that are connected.